The keep-alive setting, a 5-minute prompt cache refreshed by a `max_tokens: 0` request on the unchanged prefix every 4 minutes, ranked cheapest in Anthropic's 20-issue triage tests with 10% of turns paused. Mean USD per session:

| Rank | Setting | Claude Fable 5.1 | Claude Fable 5.2 |
| --- | --- | --- | --- |
| 1 | Keep-alive | $2.36 | $2.29 |
| 2 | 1-hour cache | $2.96 | $2.82 |
| 3 | Plain 5-minute cache | $4.50 | $4.16 |